A data analyst asked Claude in Slack for a report a while ago and keeps typing "hello?" into the thread, pinging everyone else. Claude Tag, which is Claude working in Slack on Team and Enterprise plans, understands a short list of commands, each sent as @Claude followed by the exact command word. The one she needs asks whether Claude Tag is still working and returns an answer only she can see:

```
@Claude !status
```

If the session is stuck or has the wrong context, `!restart` resets it. `!mute` quiets a thread and `!unmute` undoes that; muting is per thread by design. `!configure` returns the link to the channel's Configure page, where its behavior is adjusted. Other commands include `!fork`, `!help`, `!feedback` and `!scheduled`.